# Design note: subagent identifiers in a TypeScript Claude Agent SDK application

An application that displays subagent activity and later continues a subagent handles several identifiers. A subagent here is a separate agent instance that the main agent invokes through the Agent tool.

**Attributing messages.** To tell whether a streamed message came from inside a subagent, test `parent_tool_use_id`, which is set on messages from a subagent's context. To tell which subagent, read `agent_id` on assistant and user messages. It holds the same value as the `task_id` found on `task_started` and the subagent's other task events, and it stays the same when the subagent is resumed. The field requires TypeScript Agent SDK v0.3.292 or later, so guard the read:

```typescript
const msg = message as any;
if (msg.parent_tool_use_id && msg.agent_id) console.log(`agent_id: ${msg.agent_id}`);
```

**Preparing a resume.** The ID to name in a resume prompt appears as `agentId:` text in the Agent tool result. For messages whose type is `"assistant"` or `"user"`, turn the content into one string and search it, with no code for nested block types:

```typescript
const match = JSON.stringify(message.message.content).match(/agentId:\s*([\w-]+)/);
```

Keep that value together with the `session_id` of the query, because a resume needs both.

**Where the history lives.** Subagent transcripts are written to separate files and persist independently of the main conversation. They are subject to a cleanup period named `cleanupPeriodDays`, which a design that resumes subagents long after their first run should take into account.